Explaining why a message was or wasn't useful gives an agent something to apply to the next case. "Vendor updates only matter to me when a date or a price changes" states a reason that extends to later vendor updates. Feedback of this kind, about the work itself or about how proactive the agent is, shapes Claude Duet (research preview), which can keep notes on preferences and fit the person more closely as time goes on.